**When the drop setting is unavailable or insufficient**

Some Claude API sessions cannot be rescued by `prefix_mismatch_behavior: "drop_block"`: the setting may be impossible to send, or thinking may be turned off. It also falls short once injected text, a secret or personal data has been taken out, because the thinking stays in stored history. First inspect the messages. Any `role: "system"` message, or two same-role messages in a row, means every `thinking` and `redacted_thinking` block goes. Otherwise cut from the block the 400 names through all later ones, permanently. This procedure is removing invalid thinking by hand.